`base64.standard_b64encode(pdf_file.read()).decode("utf-8")` is the Python expression that prepares a PDF, opened in `"rb"` mode, for Claude token counting. The string it produces becomes the `data` field of a base64 `source` inside a user `document` block, sent with the Anthropic Python SDK:

```python
import base64
import anthropic

client = anthropic.Anthropic()

with open("/path/to/document.pdf", "rb") as pdf_file:
    pdf_base64 = base64.standard_b64encode(pdf_file.read()).decode("utf-8")

response = client.messages.count_tokens(
    model="claude-opus-5-6",
    messages=[
        {
            "role": "user",
            "content": [
                {
                    "type": "document",
                    "source": {
                        "type": "base64",
                        "media_type": "application/pdf",
                        "data": pdf_base64,
                    },
                },
                {"type": "text", "text": "Please summarize this document."},
            ],
        }
    ],
)

print(response.json())
```

The response is one total for the PDF and the text together, such as `{ "input_tokens": 2188 }`.